Function calling is another name for tool use on Claude Platform. The feature connects Claude to external tools and APIs by letting it call functions, whether the developer defines them or Anthropic provides them. Claude weighs the user's request against each tool's description to decide when a call is appropriate. Its output is then a structured call, which the developer's application runs for a client tool and which Anthropic runs for a server tool.